**Why does my code find no `injected_credential_id` on the rule event after I delete a Claude Tag credential through the API?**

Deletion uses a different field. When a Bundle credential is deleted with the Claude Tag API (beta, Claude Enterprise only), the Activity Feed's `ccr_agent_proxy_rule_deleted` event holds the credential's `id` in `cascade_trigger_credential_id`. The `injected_credential_id` field is where `ccr_agent_proxy_rule_created` and `ccr_agent_proxy_rule_updated` put that `id` when they concern a credential.

A proxy rule can also be a domain entry instead of a credential's hosts and paths. Every `ccr_agent_proxy_rule_` event for a domain entry holds the entry's own `id` in `rule_id`.